Whether a margin line appears on a Sales page from the Claude for Manufacturing plugin depends on who will see it. A customer-facing version leaves it out and an internal version may include it, which is the audience rule for sensitive values referenced in `secret-config.md`. Formatting has its own condition: a controlled document stays in the plant's template, and all other command-center pages follow the house style defined in `artifact-style.md`.